**Marketplace auto-update in Claude Code without network access**

Auto-update for a plugin marketplace, a catalog Claude Code installs plugins from, triggers a background check every session: Claude Code asks the marketplace's git host for new commits. When the host can't be reached, Claude Code tries to clone the marketplace again. Offline, that clone fails as well, so the failed refresh recurs in each session. Your existing checkout of the marketplace stays in place throughout.